**Parsing a page of a telemetry destination's workspaces**

Code that parses a page of a telemetry destination's workspace list from the Claude API reads two things: the entries, and a pointer to what follows. The entries, most recent at the top, are `TelemetryDestinationWorkspace` objects in an array called `data`. The pointer is a string cursor, or null when no page follows, and its name is `next_page`. Those two fields make up the top level of a List Telemetry Destination Workspaces response.